**How to run the probe in the single-agent-loop-kit baseline step**

Anthropic's single-agent-loop-kit helps move a router-and-subagents system toward one agent loop, scoring every change on the same eval. Step 1 of its skill measures the system as it is today. Before the full run, the skill has Claude run a small probe.

1. **Get permission.** Nothing is spent until the person has been told which eval will be used and which two tasks will be probed, and has said yes to those few conversations.

2. **Choose two tasks.** Take the cheapest task and the task expected to be heaviest. The `context_read` column in the kit's inventory of agents shows which agent reads the most, and that agent's tasks are the heavy ones.

3. **Run them as the variant `probe`.** Use two reps (repeated runs) of the cheap task and one rep of the heavy task.

4. **Check what it proved.** A clean probe shows that the credential works, that the network or sandbox lets the app reach the model, and that the model accepts the app's requests. If it errors, stop and sort the problem out with the person. Do not try other models or request shapes alone.

5. **Estimate the baseline** from the probe's measured token counts. The flow dir is the eval's results folder, and `k` is how many tasks are expected to resemble the heavy one:

```bash
python3 <skill folder>/scripts/estimate.py <flow dir> probe --tasks <n> --reps <r> --heavy <k>
```

6. **Check in.** Report the range the script printed, not only the likely figure, and say that the estimate rests on two tasks and the count of heavy ones. A probe of one light task scaled up can be several times too low. Ask for a yes to the baseline.